**We've already set up permissions and limited which tools our AWS agents can use. I assume those settings still apply if we install AWS Agents for DevSecOps in Claude Code?**

According to the plugin's listing in the Claude marketplace, they do. The listing says that AWS Agents for DevSecOps connects to your existing Agent Spaces and respects all configured IAM policies, tool allowlists and integration settings. In other words, the listing's claim covers three kinds of configuration: your IAM policies, the allowlists that say which tools are permitted, and the settings for your integrations. The plugin brings your AWS Ops Agent and AWS Security Agent capabilities into Claude Code, and you configure your AWS credentials after installing it.